On AWS, one Mythos model has a single path to answering users while a slow tool call stays open: InvokeModel on Amazon Bedrock (bedrock-runtime), outside AWS GovCloud. Converse doesn't provide it, and the async tools lists for Amazon Bedrock and Claude Platform on AWS don't include the model. Microsoft Foundry (hosted on Azure) omits it as well. The Claude API, both Claude Models on Google Cloud offerings, and Microsoft Foundry (hosted on Anthropic) do support this Messages API feature for the model, which is Claude Mythos 5.2.